`plugin_id` and `version` are the two path parameters of Get Plugin Version, an endpoint of the Claude API's Plugins API for Claude Enterprise organizations:

```
GET /v1/organizations/plugins/{plugin_id}/versions/{version}
```

Both are strings. `plugin_id` holds the ID of the Plugin, which carries the prefix `plugin_`. `version` accepts two kinds of value: the ID of a Plugin Version, which carries the prefix `pluginver_`, or the word `latest`, which selects the newest version.